**Q: I'm adding broadcast streaming to a C++ app on the Zoom Video SDK for Windows. Where do the answers to start, stop and status requests show up?**

They arrive as broadcast streaming callbacks on `IZoomVideoSDKDelegate`, the interface your app implements to receive SDK events. All three carry a `bool bSuccess` flag. `onStartBroadcastResponse` is called when the start broadcast response is received and also supplies a `channelID`. `onStopBroadcastResponse` delivers the stop response and has only the flag. `onGetBroadcastControlStatus` is called when the get broadcast status response is received, with a `ZoomVideoSDKBroadcastControlStatus` value alongside the flag.

```cpp
void onStartBroadcastResponse(bool bSuccess, const zchar_t* channelID) override {}

void onStopBroadcastResponse(bool bSuccess) override {}

void onGetBroadcastControlStatus(bool bSuccess,
                                 ZoomVideoSDKBroadcastControlStatus status) override {}
```